**Q: My Claude agent pages through a long list of records and totals them. Why does it burn so many output tokens?**

With direct tool calls on the Claude API, the model asks for each page in turn and then has to add up every row from every page itself. That arithmetic gets written as output tokens. In the November 2026 Claude latency cookbook, Claude Opus 5.5 at medium effort summed a year of insurance payouts this way and used about 4,400 more output tokens than the alternative (5,262 versus 816).

The alternative was programmatic tool calling, in which the model writes a script that runs in a code execution container. Code fetches the pages and does the sum, and the model reads only the total that the script prints.